# Questions and answers: building a custom approval panel on Claude Code hooks

*Which hook should light up my panel?*
`PermissionRequest` signals the moment Claude asks to use a tool. A `Notification` hook of type `permission_prompt` lags, since Claude Code runs it only after the prompt has waited about six seconds.

*Can I drop the notification hook entirely?*
Not if sandboxed commands make network requests. That prompt doesn't trigger `PermissionRequest`, and the `permission_prompt` notification type is how you learn about it.

*My Agent SDK app already has a `canUseTool` callback. Does the hook replace it?*
No. For a call that reaches `canUseTool` or a `--permission-prompt-tool`, `PermissionRequest` hooks run alongside that host, and Claude Code applies whichever decision comes first.

*Where can my panel find "always allow" style choices?*
The hook input may carry `permission_suggestions`, an optional array of permission updates that Claude Code proposes for the request, for example adding an allow rule or changing the permission mode. A Bash request to remove `node_modules` can come with:

```json
"permission_suggestions": [
  {
    "type": "addRules",
    "rules": [{ "toolName": "Bash", "ruleContent": "rm -rf node_modules" }],
    "behavior": "allow",
    "destination": "localSettings"
  }
]
```

*Will buttons built from that array match Claude Code's own dialog?*
Not reliably, because every permission dialog builds its own option list. Three mismatches are possible:

- Some dialogs, including the one for file edits, never read the array and derive options from the request.
- A suggestion can remain in the array while its option is withheld, as when `allowManagedPermissionRulesOnly` hides rule-saving options.
- An option can exist with no suggestion behind it. **Yes, and switch to auto mode** is one: it changes the permission mode directly rather than through a permission update.